A product manager at a small software company is about to build her first product with AI agents for marketers. She wants to hear from a team that has already shipped one, and she missed the conference where such talks were given.

One session from Code w/ Claude 2026 matches her question: "How AirOps chases friction to build AI products with Claude." In it, AirOps shared what it called opinionated lessons from building AirOps Next (Quill, Playbooks and Inbox) on top of Claude Managed Agents and the Claude Agent SDK. The subject is close to hers, since the session description deals with shipping agents into content marketing as a specialized professional workflow.

Missing the event does not shut her out, because the session is available as a recording. The Code w/ Claude session page on claude.com offers a "Watch recording" link.